The MCP server card in a Claude Console session may show **Connect** or **Needs vault** during the MCP tunnels quickstart on Claude Platform (research preview). Either can be ignored, because the sample server requires no authentication. After creating the session, send:

> Use the hello tool to greet tunnel.

A tool call should appear, followed by its result. Seeing both verifies the tunnel end to end.